`AskUserQuestion` is the tool the QuickDesign skill (anthropics/claude-plugins-community) tells Claude to call when a confirmation gate is a choice between alternatives, such as model, style, aspect ratio or regenerate vs proceed. Instead of a prose question, the user gets a clickable picker with each option's tradeoff visible, and the answer returns in a structured envelope. Free-form replies are kept for open-ended approval. By the tool's convention, a recommended option goes first with the suffix appended:

```
1. label: "Seedance 2.0 R2V (Recommended)"
```